**Q: Our Safety Cases job ran fine until our org was moved under a parent organization. Now it gets 403s. What happened, and will a new key see our sibling orgs' cases?**

Joining a parent organization is the cause. On Claude Platform, Console Admin API keys created before your organization joined lose their access to the Safety Cases API, the beta part of the Compliance API for Safety Cases that Anthropic sends, and requests with them return 403. Create another Console Admin API key and switch the job over to it.

The new key won't show you other organizations' cases. A Console Admin API key reaches the Safety Cases of its own organization and no others, and having a parent organization doesn't widen that reach.